A CFO must choose between hiring abroad through an EOR (employer of record) and setting up a legal entity, and he wants to know what tips the balance. The `international-expansion` skill in the employment-legal plugin of Anthropic's claude-for-legal repository lists six factors:

| Factor | Toward EOR | Toward entity |
|---|---|---|
| Headcount in 12 months | Fewer hires | More hires |
| Timeline to first hire | Short runway | Longer runway available |
| Strategic commitment | Testing the market | Long-term presence |
| Cost sensitivity | EOR markup acceptable | Scale makes entity more efficient |
| Control needs | Low; EOR employer handles local HR | High; direct employer relationship wanted |
| IP sensitivity | Lower | Higher; entity ownership cleaner |

Claude is told to apply these factors to the intake answers and frame the choice, leaving the decision to the CFO and tax counsel.